Grader type, input origin, the meaning of "good" and guardrails can all be put to a user in a single step while an eval for a Claude app is being built. Four related questions is the most one call can hold, with two to four choices apiece, and a free-text "Other" entry is added automatically. The tool providing this in `/claude-api build-eval`, a `claude-api` skill command, is `AskUserQuestion`. Headless runs may lack it, which means short questions are asked one by one instead.